**Where in my stream loop should `acc.Accumulate` sit: at the top, or inside the branch that handles deltas? Using the Anthropic Go SDK with Managed Agents live previews.**

Put it at the top, ahead of any branching. `anthropic.BetaManagedAgentsEventAccumulator`, the helper that assembles partial message text for live previews, is meant to receive every event on the Claude Managed Agents stream. If the call lives inside your delta branch, the accumulator sees only `event_delta` events, which is not how it is fed.

```go
var acc anthropic.BetaManagedAgentsEventAccumulator
for stream.Next() {
    event := stream.Current()
    acc.Accumulate(event) // every event, delta or not
    // branch on the kind of event here
}
if err := stream.Err(); err != nil {
    panic(err)
}
```

Reading is the part that belongs in the delta branch, through `acc.AgentMessageText(event.EventID)`. The stream must have been opened with `EventDeltas: []anthropic.BetaManagedAgentsDeltaType{"agent.message"}`.